The finance lead at a 3D-printing quote service asks whether the token target that the quoting agent receives is a guarantee. One job on Claude Opus 5.6 ended slightly above it.

It is not a guarantee. A task budget (`task_budget`, beta on the Messages API for supported models) is a soft hint for a full agentic loop. Claude Opus 5.6 might occasionally exceed it when interrupting an action would be more disruptive than completing it. A hard cap on cost or latency comes from adding a reasonable `max_tokens`, which is enforced on each request. The budget is the target to pace against, and `max_tokens` is the ceiling that prevents runaway generation. In Python:

```python
with client.beta.messages.stream(
    model="claude-opus-5-6",
    max_tokens=32000,
    output_config={"task_budget": {"type": "tokens", "total": 64000}},
    messages=[{"role": "user", "content": "Prepare a quote for these parts."}],
    betas=["task-budgets-2026-03-13"],
) as stream:
    response = stream.get_final_message()
```